**Q: What does the output of the roadmap-update skill actually look like? I want to know what I'd be handing my team.**

The roadmap-update skill in Anthropic's Product Management plugin has Claude produce a roadmap summary with up to four parts. A status overview counts items in progress, completed this period and at risk. The roadmap items follow, each with its name and one-line description, status indicator, target timeframe or date, owner and key dependencies. Items are grouped by timeframe or quarter, or by theme or goal if you prefer. A risks and dependencies part covers blocked or at-risk items, cross-team dependencies and items approaching hard deadlines. For updates to an existing roadmap, a final part summarizes what changed.